**WaitForAuthentication in the Zoom plugin's Windows SDK example**

`WaitForAuthentication` is the function in the Zoom plugin's Windows SDK example that waits for the authentication callback. It loops until the flag `g_authenticated` is set (or `g_exit` is), processing Windows messages on each pass. Its `timeoutSeconds` parameter defaults to 30, and it returns `false` once that time has elapsed. Every iteration ends with a sleep of 100 milliseconds to avoid CPU spinning.

```cpp
bool WaitForAuthentication(int timeoutSeconds = 30) {
    auto startTime = std::chrono::steady_clock::now();
    while (!g_authenticated && !g_exit) {
        // message processing and timeout check omitted
        std::this_thread::sleep_for(std::chrono::milliseconds(100));
    }
    return g_authenticated;
}
```